# Settings precedence in the Python Agent SDK

Settings precedence decides which value wins when the Python Agent SDK loads more than one settings file. Most settings follow this order, from highest to lowest:

1. Local settings, in `.claude/settings.local.json`
2. Project settings, in `.claude/settings.json`
3. User settings, in `~/.claude/settings.json`

The order covers most settings rather than all of them. Which of the three files load at all is controlled by the `setting_sources` option of `ClaudeAgentOptions`.